Each morning, a scheduled task has Claude summarize the files in Adaeze's operations folder. She renamed the folder on Tuesday, and on Wednesday Claude couldn't reach it. Claude Desktop on her Mac, which runs macOS 14, never asked about the new name.

Claude Desktop can normally offer to keep a renamed or moved folder connected to a cloud session, but it doesn't ask while Claude is running a scheduled task. In that case Claude can't reach the folder.

A second exception concerns how a company sets up the app. If an organization deploys Claude Desktop with its own model provider and doesn't host sessions on its own servers, the question isn't asked either.

Both cases have the same remedy. Adaeze connects the folder to the session again from its new location so that Claude can use it.